**We keep our Claude Managed Agents agent definitions in git. Will the login for our MCP server have to be committed with them?**

It won't, because authentication has no place in the agent definition. An `mcp_servers` entry carries three things: `type`, `name` and `url`.

```python
mcp_servers=[
    {"type": "url", "name": "my-tools", "url": "https://my-mcp-server.example.com/sse"},
]
```

Credentials for that URL are stored in a vault, a separate object, and the vault is attached when a session starts. In the Python SDK's beta namespace:

```python
session = client.beta.sessions.create(
    agent=agent.id,
    environment_id=environment.id,
    async_tools={"type": "enabled"},
    vault_ids=[vault.id],
)
```

So the agent states where the server is, and the session supplies the means to authenticate to it.